A Claude Code session running on your computer can be steered from a phone or a web browser. The command that makes this possible is `/remote-control`. People who want it on every time can use the `/config` setting named "Enable Remote Control for all sessions". The capability starts out turned off, and some organizations disable it by policy, so run `/help` to see whether your session has it.